**The `agent_id` path parameter of Archive Agent**

`agent_id` is the only path parameter of the beta Archive Agent endpoint for Claude Managed Agents on Amazon Bedrock. It is a string, and it holds the unique identifier of the agent to archive. The value goes into the URL between `/agents/` and `/archive`:

```
POST /anthropic/v1/agents/{agent_id}/archive
```

An agent ID looks like `agent_011CZkYpogX7uDKUyvBTophP`, the `id` shown in Anthropic's sample response for this endpoint.